For a climate simulation codebase, a lab programmer wants several Claude agents to inspect solver modules and wants each report double-checked before the lead agent writes conclusions. The `run_workflow` function in Anthropic's orchestration mode example (Claude API, Python SDK) does this in two waves on one thread pool. Here `run_one` runs a single subagent, and `verify_prompt_for` builds a prompt that asks a subagent to refute a result.

```python
with concurrent.futures.ThreadPoolExecutor(max_workers=MAX_CONCURRENT) as pool:
    results = list(pool.map(run_one, subtasks))
    verify_prompts = [
        verify_prompt_for(task, result) for task, result in zip(subtasks, results)
    ]
    verdicts = list(pool.map(run_one, verify_prompts))
```

Verification begins once the first wave completes. The function returns one joined string in which each `[agent N: task]` result is followed by its `[verify N]` verdict, so the orchestrator, the lead agent, can weigh the two together. Such fan-out multiplies token usage, so it suits work that justifies the cost.